An accounting software team maintains three plugins in one repository: one for invoices, one for payroll summaries, and one for expense reports. Their release manager, Ines, hopes to get all three listed in one pass. When she selects **Submit for review** in the developer portal, she is stopped by **Pick one plugin first**.

The Claude plugin directory takes one plugin per submission. In a marketplace repository, which holds several plugins, each plugin folder (a folder containing `.claude-plugin/plugin.json`) has to be validated and submitted on its own.

Ines makes three submissions at claude.ai/directory/manage. For each one she selects **Submit new**, chooses **Plugin bundle**, enters the repository and that plugin's folder on the **Source** step, selects **Validate**, fixes any finding marked **Blocking**, and then selects **Submit for review**.